**The `updated_since` query parameter**

`updated_since` is a query parameter of `GET /v0.1/servers`, the server-listing endpoint of the MCP Registry REST API (in preview). It filters the list to servers that have been updated since a given timestamp, and it takes that timestamp in RFC 3339 date-time format. This request fetches servers updated since 2025-10-23:

```bash
curl "https://registry.modelcontextprotocol.io/v0.1/servers?updated_since=2025-10-23T00:00:00.000Z"
```